**Letting a cloud session reach files on your computer**

A task that reads a folder on your machine, drives your browser, or operates your computer needs a path from the cloud to that device. In Claude Cowork, that path is the Claude Desktop app for macOS or Windows, which must be open and connected for those three capabilities. Quitting the app or letting the computer sleep doesn't end the Cowork session, but Claude can only get to those local resources while the app is left running.